**What does the Claude Security plugin actually do when I point it at a repo?**

The Claude Security plugin runs a vulnerability scan of your codebase inside a Claude Code session, and it uses multiple Claude agents to do it. By default, a scan of a whole repository goes through several stages. The agents map your architecture, hunt for vulnerabilities, and independently review every finding. The report is written only after that review, so each finding in it has been checked separately from the step that discovered it.

One rule applies before you run it: scan only code that you own or have permission to test.